Universal acceptance as an advisor and the fewest options as an executor belong to the same two models. The advisor tool, in beta on the Claude API, has an executor model do the work and an advisor model guide it. No listed executor rejects these two as advisors, whether it comes from the Haiku, Sonnet, Opus, Fable or Mythos line. When they do the work themselves, however, they can consult only each other or their own model. The two are Claude Mythos 5.2 (`claude-mythos-5-2`) and Claude Fable 5.2 (`claude-fable-5-2`).